**Q: We mostly want Claude working with Zoom Docs, both making new ones and reading existing ones, and maybe whiteboards later on. What permissions does the Zoom plugin's Docs connector need, and where does the token go?**

The dedicated Zoom Docs MCP connector uses two OAuth scopes, according to the partner-built Zoom plugin in Anthropic's knowledge-work-plugins repository. Add `docs:write:import` for Docs creation, which the `create_file_with_content` tool needs. Add `docs:read:export` for Docs retrieval, which the `get_file_content` tool needs and which reads file content in Markdown format. Export the resulting token as an environment variable:

```bash
export ZOOM_DOCS_MCP_ACCESS_TOKEN="YOUR_DOCS_ACCESS_TOKEN"
```

Zoom Whiteboard MCP uses a separate scope set, which is covered in the plugin's whiteboard skill.